Comparing a portfolio requires something to compare it with, such as a model or an index. When a user asks Claude which benchmark fits, asks for a portfolio to be measured against a model or index, or asks to set a benchmark, the BlackRock Advisor Center plugin has a skill that helps pick or confirm that benchmark subject. That skill is called `guided-benchmark-selection`.